# Comparison: what the SDK thread helper handles and what stays with you

The Claude Messages API's message threads (beta header `message-threads-2026-08-12`) let later requests in a conversation send only their new messages. You can drive a thread through the SDK's thread helper or write the create and continue requests yourself. The two routes differ most on unusual responses.

**A refusal.** When `stop_reason` is `"refusal"`, the thread should not be continued. The helper opens a new thread unprompted. A hand-written loop has to issue the new create request itself, dropping or rephrasing the turn behind the refusal.

**A reply from a fallback model.** With server-side `fallbacks` on the Claude API, a `fallback_message` entry in `usage.iterations` marks a reply that the thread did not store, because one thread means one model. The helper resends the full conversation, covering that reply and your next message, as a create request that keeps the server-side fallback beta header. Manual code must do likewise.

**Output that never fits its schema.** Here the helper needs watching. The failure shows up as `stop_reason: "schema_enforcement_failed"`, or on a stream as an `error` event. The API might not store the response, yet the helper can keep it. In your own loop with a schema or strict tools, exclude the response from your history and start a fresh thread straight away instead of waiting for a 404.

**Fallbacks that were never tried.** On a Claude Opus 5.6 or Claude Sonnet 5.6 thread, the API might pass over the fallback models, raise no error, and hand back the refusal. Getting them tried takes a request with the full conversation and no `thread`. If a tool runner is using a thread, turn the thread off.